**What 2 minutes of setup provides**

Two minutes is enough, by the plugin's own preamble, to record four things about a contracts user (role, practice setting, jurisdiction, and whether the playbook side is sales or purchasing) and to fill five more with working defaults: playbook positions, escalation thresholds, LoL (limitation of liability) cap, indemnity direction and house style. That is the quick option of the cold-start interview in the commercial-legal plugin, which Anthropic publishes in its claude-for-legal repository.